Halving the bill is possible by sending work through the Batch API, which discounts input and output by 50%: $3 per million input tokens becomes $1.50, and $15 per million output tokens becomes $7.50. Prompt caching has rates of its own. Storing a million tokens costs $3.75 for the 5-minute cache or $6 for the 1-hour cache, and reading a million back costs $0.30. These amounts are the prices of one model, the legacy Claude Sonnet 4.6.